Memory store directories, located at `/mnt/memory/<store>/` in a self-hosted sandbox for Claude Managed Agents (beta), exist only while a worker is handling a session. The worker creates them at the moment it claims the session. It deletes them once it finishes with that session, and it also deletes them if you stop the worker gracefully. Only the local copies go away in this cleanup; the memories themselves remain in the store.